**Error handling for plugin settings files**

Error handling, as recommended by the plugin-dev plugin-settings reference, means that a Claude Code plugin hook fails gracefully instead of crashing. It covers two cases. A missing settings file is not an error, only a sign that the plugin isn't configured, so the hook exits 0. An empty critical field indicates a corrupt file, so the hook prints "Settings file corrupt" to stderr, removes the file and also exits 0.

```bash
if [[ ! -f "$FILE" ]]; then
  exit 0  # No error, just not configured
fi

if [[ -z "$CRITICAL_FIELD" ]]; then
  echo "Settings file corrupt" >&2
  rm "$FILE"  # Clean up
  exit 0
fi
```